**A teammate's script ends with `docker compose down -v`. Can we reuse it while upgrading self-hosted Claude Managed Agents?**

*He says it only touches whichever folder it's run in, so we'd point it at the retired one.*

Don't reuse it in that form. Adding `-v` to `docker compose down` deletes your database, and the choice of folder doesn't protect you. In a Docker Compose upgrade of self-hosted Claude Managed Agents, the old Compose directory and the new one control the same stack. Running `docker compose down -v` from either of them destroys the same database.

Remove the option from the script. When the upgrade calls for stopping the old stack, the command is plain `docker compose down`, with no `-v`.